**An admin rotated a secret in claude.ai yesterday, and now the credential ID in our config isn't found by the Claude Tag API. Did rotating it wipe the credential?**

Not necessarily. A credential in a Claude Tag Bundle receives a different ID whenever a person replaces its secret in claude.ai. Your config still holds the old ID, which now returns `404`, and that status alone doesn't show that the credential was deleted.

To recover, list the Bundle's credentials through the Claude Tag API (in beta, for Claude Enterprise organizations only) and search for an entry whose name and hosts match the one you had. If you find it, update your config with the new ID.